**What actually happens if I open Claude during quiet hours?**

You see a reminder that you set this time aside. From there you can choose "Continue" to proceed into Claude, or you can come back later. Quiet hours are the days and times you have reserved in Claude's settings for something else, and they are meant as light friction, not a hard lock, so continuing is always possible. They apply across the web, Claude Desktop, and Claude Mobile, and they are in beta on Free, Pro, Max, and Ultra plans. The days and times can be edited under Settings > Wellbeing (Settings > Time and focus in the older Settings layout).